Zero occurrences for one instruction and 17 runs out of 20 for another: both counts came from a single measured case of a Claude-powered app. The forced-reasoning ritual was the one with no engagement anywhere, and the plan-file instruction was the one acted on in most runs. A prompt scaffold is thus not simply obeyed or ignored as a whole, and an engagement census should be expected to return this kind of mixed picture.